`subagents.inline_agents` is a setting in the `multiagent_20261001` block of Claude Managed Agents (beta), and it is on by default. While on, the coordinator (the agent that delegates work in a session) can also delegate to agents it defines itself, in addition to those listed in `subagents.predefined_agents`. Such inline agents run on the coordinator's model and have all of the coordinator's tools. A value of `{"type": "disabled"}` removes this ability.